**Q: Interest group calls in MCP are only informal chats with nothing binding, so the antitrust rules don't matter there, do they?**

They do matter there. The Antitrust Policy of the Model Context Protocol (MCP) project applies in every group meeting, and that covers interest groups just as it covers working groups. It is true that an interest group's decisions are non-binding and reached by rough consensus, while a working group's decisions are binding within its scope. That difference has no effect on the policy's reach. Whether you attend a Security interest group call or a Transports working group call, the MCP Antitrust Policy is in force during the meeting.